**Objects with `"type": "user"` in an increase request response**

Two small objects marked `"type": "user"` appear in the Claude API's example response for a retrieved spend limit increase request. Each pairs that type with a `user_id`, such as `"user_01WxYzAbCdEfGhJkMnPqRsTu"`, and shows no name or email address. This differs from the example's `actor` objects, whose type is `"user_actor"`. In the Get Spend Limit Increase Request example, the two `"user"` objects live in `spend_summary` under the keys `scope` and `source`.